**I'm tuning how aggressively my Claude agent sheds old tool output, and I'd love per-request figures on what was dropped. Which fields give me that?**

Find the entry whose `type` is `clear_tool_uses_20250919` in the response's `context_management.applied_edits` array. That is the Claude API's report for tool result clearing, and it carries two counts:

```json
{
  "type": "clear_tool_uses_20250919",
  "cleared_tool_uses": 8,
  "cleared_input_tokens": 50000
}
```

Here `cleared_tool_uses` says that 8 tool uses were cleared, and `cleared_input_tokens` says that 50,000 input tokens were removed from the prompt. Tracking both across requests shows the effect of changes to the strategy's `trigger` and `keep` options. Tool result clearing is one strategy of context editing, a beta feature that needs the `context-management-2025-06-27` header.